Plugin and marketplace authors for Claude Code can put a `$schema` key in `plugin.json`, and can put `$schema`, `version`, and `description` at the top level of `marketplace.json`, and have those keys accepted during validation. This has held since Claude Code 2.1.120, the release that widened what the validation command allows. The command in question is `claude plugin validate`.